**Worked example: the spam controls a publisher meets in the MCP Registry**

A developer wants to list a publicly available Model Context Protocol (MCP) server in the MCP Registry, the official metadata repository for publicly accessible MCP servers, which is currently in preview. The chosen name is `com.example/server`. Three spam prevention mechanisms apply to this submission: namespace authentication requirements, character limits with validation, and manual takedown.

*The namespace.* In `com.example/server`, the reverse DNS part of the name ties the server to a domain. The developer has to show ownership of that namespace, and the registry verifies ownership through GitHub, DNS or HTTP challenges. Had the name been `io.github.username/server`, it would be tied to a GitHub account instead. Because only the legitimate owner of an account or domain can publish under the matching namespace, the requirement blocks arbitrary spam submissions.

*The metadata.* The developer describes the server in the standardized `server.json` format, which holds the name, the server's location, execution instructions and other discovery data such as a description. Free-form fields are not open-ended: the registry puts strict character limits on them and applies regex validation, meaning that the text is checked against regular expression patterns. The purpose of both is to prevent abuse, and the developer writes the free-form text to fit them.

*After publication.* Passing the first two controls does not make a listing permanent. The registry maintainers can remove a server by hand if it is spam or malicious. To learn what content gets removed, the developer reads the registry's Moderation Policy.